Versine, a plugin on the Claude marketplace, gives Claude several abilities around a user's money. Claude can look at the balance and recent activity, find a contact, and draft either a payment or a request for money. Drafting is not the same as sending, though. Per the Versine listing, nothing leaves the account until the user has reviewed the draft and approved it with their passkey in the Versine app.